# Runbook: trying a new agent version on a small share of sessions

Use this procedure when a Claude Managed Agents agent has a new version and most traffic should stay on the old one for now. A session is one instance of the agent inside an environment, and agents are versioned resources.

1. **Find every place that passes the agent ID as a string.** A call with `agent=agent.id` gives the new session the agent's latest version, so those call sites cannot hold traffic back.
2. **Pin the stable path.** Replace the string with an object that has `type: "agent"`, an `id` and a `version`. In Python:

   ```python
   pinned_session = client.beta.sessions.create(
       agent={"type": "agent", "id": agent.id, "version": 1},
       environment_id=environment.id,
   )
   ```

   This session runs exactly version 1, whatever the latest version is.
3. **Pin the trial path to the new version number.** Your own code chooses which requests take each path. Pinning is what allows new versions to be staged independently.
4. **Widen the trial** by sending more new sessions down the trial path.

**Services in other languages.** The C# and Go SDKs capitalize the field as `Agent`. If the same call seeds the session with starting events, that field is `initial_events` in Python, `initialEvents` in Java and PHP, and `InitialEvents` in C# and Go.

**Platforms.** Sessions are in beta, with the header `managed-agents-2026-04-01`, on the Claude API, Amazon Bedrock, Claude Platform on AWS and Claude Models on Google Cloud (Anthropic managed). Do not copy the snippet to Amazon Bedrock unchanged. Most standard session samples need edits there and some parts don't apply, so consult the Claude Managed Agents for Amazon Bedrock documentation first.